The Messages API is the one API listed for Claude's web fetch tool on Microsoft Foundry, and that is true for deployments hosted on Azure as well as those hosted on Anthropic. Web fetch retrieves full content from specified webpages and PDF documents. Its other route, the agent toolset in Managed Agents, is listed for three different platforms: the Claude API, Claude Platform on AWS, and Claude Models on Google Cloud (Anthropic managed). Azure-hosted Foundry deployments are also limited to the `web_fetch_20250910` version.